**`ant apply --dry-run -v`**

`--dry-run -v` turns `ant apply`, the Managed Agents sync command of Anthropic's `ant` CLI (2.18.0 or later), into a preview: it prints the plan with every field and changes nothing. Without those options, the command prints the plan and then asks (y)es / (n)o / (d)etails, a prompt that needs a terminal.

```sh
ant apply --dry-run -v agents/summarizer.md environments/cloud.yaml
ant apply agents/summarizer.md environments/cloud.yaml
```